More than 1.1 billion people (1.1B+) and more than 65 million companies (65M+), reached across 40+ data providers, is the search coverage claimed for one sales plugin in the Claude marketplace. The plugin is Unify, and the numbers come from its own listing at claude.com/marketplace/plugins/unify, which describes it as a way to find, enrich and sequence prospects.